**Before I try it on a real hire, what does the document from the HR plugin's `/onboarding` command look like? Is it one long list or does it have some structure?**

It is a structured Markdown plan. The `/onboarding` skill, in the `human-resources` plugin of Anthropic's anthropics/knowledge-work-plugins repository, opens its output with a header carrying the new hire's name, role, start date, team and manager:

```markdown
## Onboarding Plan: [Name] — [Role]
**Start Date:** [Date] | **Team:** [Team] | **Manager:** [Manager]
```

Eight sections follow in this order: Pre-Start (Before Day 1), Day 1, Week 1, 30-Day Goals, 60-Day Goals, 90-Day Goals, Key Contacts and Tools Access Needed. Pre-Start and Week 1 are checklists, the goals are numbered lists, and the rest are tables.